# Running Claude Code's self-hosted Agent Proxy in a pod

The self-hosted Agent Proxy, in public beta, sits between Anthropic and your runners, which are the processes that host Claude Code sessions. Runners register through it by default, and it keeps their Anthropic tokens in memory. It can run on a Linux VM or in a Kubernetes pod. A pod is appropriate only when nothing apart from the cluster's own controllers and administrators can read the proxy's secrets or change the proxy. If you can't confirm both conditions, use a VM.

A pod doesn't need a different launch recipe. It takes the command and settings from the proxy's example systemd service file for a VM, and runs them as the proxy's non-root user, with the files that the proxy reads.

The container image carries Claude Code v2.1.352 or later rather than the proxy's own binary. At start, the `run` command fetches that binary into `$XDG_DATA_HOME`. It refuses any folder on that path that another user can write, and the top folder of an `emptyDir` volume is one such folder.

Sensitive material is divided among three Kubernetes Secrets: the Agent Proxy key, the interception certificate authority (CA), and the TLS files. The split lets you replace one without reading the other two. The proxy's user gets read access through each Secret's file mode or through the pod's group, and no other workload or container in the pod may share that group.

One replica works, and so do several. Replicas can share a single Agent Proxy key. A session can land on any replica behind your Kubernetes Service or load balancer, so every replica needs the same interception CA and listener certificate, proxy settings, secrets file, and request hook.